Claude Mythos 5.2, Claude Mythos 5.1, Claude Mythos 5 and Claude Mythos Preview retain thinking blocks from earlier assistant turns by default on the Claude API. The same default applies to Claude Fable 5.2, Claude Fable 5.1 and Claude Fable 5. Retained blocks stay in the conversation history and count toward the context window in the same way as any other input tokens.